**Mobile app restriction in HIPAA-ready organizations**

The Mobile app restriction setting, which determines whether members can use Claude Mobile apps with their work account, can be changed in a HIPAA-ready organization. Owners, Primary Owners, and users in custom roles with Owner access are able to change it. Selecting a different option doesn't change which features the organization's business associate agreement (BAA) covers.